To explain a financial variance, Claude can follow a four-part layout. The headline reads "[Line Item]: [Favorable/Unfavorable] variance of $[amount] ([percentage]%) vs [comparison basis] for [period]". A Driver line names the primary cause and adds 2-3 sentences that explain and quantify the business reason. Outlook takes one of One-time, Expected to continue, Improving or Deteriorating, and Action takes one of None required, Monitor, Investigate further or Update forecast. This layout is the narrative structure defined by the variance-analysis skill of the finance plugin in Anthropic's knowledge-work-plugins repository.